Vanta's Claude-powered remediation instructions, which tell customers how to fix failed compliance tests, are presented in its case study as a competitive differentiator. Customers described them as "the bees knees" and as "significantly more intuitive". One customer stated: "We selected Vanta over competitors because their generated remediation instructions are a huge timesaver and an invaluable tool for our team."